# Design note: what a Claude Code background session starts with

A background session runs without an attached terminal and is managed from agent view (`claude agents`, research preview). It is useful only if it begins with the right endpoint, plugins and history. Four fixes concerned that starting state.

**Endpoint.** Each session has a worker process. Claude Code v2.1.251 began forwarding to that worker a cloud provider gateway exported in the dispatching shell, such as `ANTHROPIC_VERTEX_BASE_URL` or `ANTHROPIC_BEDROCK_BASE_URL` with its auth-bypass flag. Forwarding followed the same conditions as `ANTHROPIC_BASE_URL`. Earlier releases dropped the endpoint and flag, so a session backgrounded or dispatched from a shell authenticated only through such a gateway failed every request.

**Plugins.** A plugin marketplace supplies plugins that carry skills, agents, hooks and MCP servers. A session could start while another Claude Code process was refreshing a marketplace, for example a sibling session running the marketplace auto-update. Such a session could lack all of that marketplace's components for its entire run. Version 2.1.251 kept the plugins available.

**History.** Version 2.1.246 fixed `/fork` in a session that itself began as a copy and has recorded no new prompt since. Three kinds qualify: an attached `/fork` copy, a session reattached after `←` or `/background` moved it to the background, and one started with `claude --resume <id> --fork-session`. The fix copied the full conversation. Before it, `/fork` printed its normal confirmation but produced an empty copy, and backgrounding with `←` or `/background` lost the conversation likewise.

**Directory.** The background service, which opening and dispatching sessions rely on, was changed in v2.1.246 to launch from the home directory. On macOS and Linux, a deleted or moved starting directory stopped blocking the launch.